**Why an MCP server declared in a cloned repository is ignored**

A team may commit an MCP server declaration to its repository and expect Claude to pick up the server after cloning the code. In Claude Tag that doesn't work, because the file isn't loaded from a cloned repository. What gets loaded is the `.mcp.json` that belongs to a plugin attached in Claude Tag, so the declaration has to ship inside such a plugin.